After six months on the Claude API, a fleet-maintenance agent that tracks each delivery van's recurring faults is being ported to Amazon Bedrock. Its developer, Ines, copies over the request code that saves and reads those long-lived notes, beta header included, and stops to check whether that value still applies.

It needs to change. The notes are kept in memory stores, which let a Claude Managed Agents agent carry information between sessions and are in beta for all models. Amazon Bedrock expects `managed-agents-2026-04-01` on memory store requests. The `agent-memory-2026-07-22` header that her Claude API code used shouldn't be sent there.

One more difference affects her port: on Amazon Bedrock the agent reaches a store through memory tools that the service runs, not through a directory mounted in the sandbox. AWS's documentation covers the setup.